**One of my Claude Code sessions runs with permissions bypassed. If another of my sessions sends it a message, does it go straight through?**

No, that message waits for you. Claude Code 2.1.224 (August 7, 2026) added the `crossSessionInbound` and `dialogExpiry` settings in the same release as cross-session messaging, the macOS and Linux feature that lets Claude Code sessions message each other with `SendMessage`. Under the behavior that release described, a cross-session message sent to a session running with bypassed permissions was held for your approval, and messages to other sessions were delivered automatically.

Version 2.1.232 (August 13, 2026) then added two `/config` rows: "Dialog expiry" and "Messages from your other sessions", the latter with accept, hold, and refuse choices for inbound messages.